Wei maintains container base images for several teams. Two requests arrive on the same day: the data team wants to deploy a Python agent, and the web team a TypeScript one, both built on the Claude Agent SDK. His habit is to hand out an old general-purpose image without checking its versions.

A container that hosts the Agent SDK needs the language runtime of the SDK in use, at a minimum version:

- **Python SDK:** Python 3.10+
- **TypeScript SDK:** Node.js 18.14+

The data team's image therefore needs Python 3.10 or later, and the web team's needs Node.js 18.14 or later. The minor version matters for Node.js: an image with an 18.x release earlier than 18.14 falls below the requirement, just as Python 3.9 does for the Python SDK.